**Explaining a repository's setup once**

A data engineer notices that Claude lacks the database client her project needs, and colleagues in two other Slack channels keep re-explaining the same pull request labels for the same repository.

With Claude Tag (Claude in Slack), conventions and setup for one repository belong in a `CLAUDE.md` file at the repo root: file layout, PR labels and dependencies to install. Anyone with write access to the repository can edit it, and it reaches any session that works in that repo, from any channel.

Sessions run in a sandbox with a standard set of preinstalled tools. When the repository needs more, such as a language runtime or a database client, the install commands go in `CLAUDE.md`, and Claude runs them when its work needs them. The engineer commits both the label conventions and the install commands. The file is guidance, so a mandatory label still needs a repository rule.